A technical writer is asked to improve a one-line blurb on a search tool and wonders what a thorough version contains. The Node/TypeScript guide in Anthropic's mcp-builder skill (anthropics/skills, for v1 of the MCP TypeScript SDK) gives a model in the `description` of its sample tool `example_search_users`. It opens with what the tool does and does not do: "It does NOT create or modify users, only searches existing ones." Four sections follow. Args lists each parameter's type and meaning, with range and default where they apply. Returns shows the JSON output schema with commented fields. Examples gives "Use when" cases and a "Don't use when" case that names `example_create_user` as the tool to use instead. Error Handling lists the returned messages, such as "Error: Rate limit exceeded" for a 429 status and "No users found matching '<query>'" for an empty result.